# The life of a Claude Academy enrollment, from sign-up to deletion

The Admin API reports each member's participation in a Claude Academy course as an enrollment. Following one record through time shows which fields move and when.

**Sign-up.** The record's `created_at` holds the moment the member first enrolled. For an enrollment that came from Skilljar, the former course site, the date is the one Skilljar had. As long as the member has neither started a lesson nor taken a quiz on Claude Academy, the status type is `enrolled`.

**Study.** Starting a lesson or taking a quiz makes the status `{"type": "in_progress"}`. The status is always an object with a `type`, not a bare string. A member who withdraws from the course has the status type `withdrawn`.

**Completion.** The `completed` status is final, and it is the only status with a `completed_at` field. That field gives the time of completion, or `null` when the date isn't known.

**Badge.** `badge_issued_at` is the time the member got the course's badge. It is `null` for a member who doesn't have the badge.

**Bookkeeping along the way.** `updated_at` is the latest of these times: when Claude Academy recorded the enrollment, when its status or badge last changed, and when the member moved it to your organization. All times are in UTC.

**Deletion.** The enrollment is deleted if the member deletes their Claude Academy data, and also if the member deletes their Claude account.

The four statuses above may not remain the only ones, since Anthropic can add others. Code that meets an unfamiliar `status.type` should handle the enrollment as not completed.